At a regional lender, a credit analyst receives borrowers' numbers in whatever form they arrive: a CSV export one day, JSON from a portal the next, figures typed into an email after that. He works out the same ratios by hand each time and wants a repeatable health check with a tidy write-up.

A custom skill, which is an expertise package you upload to the Claude API to teach Claude your own method, suits this job. The Claude Cookbook tutorial "Building custom Skills for Claude" (October 15, 2025) includes a Financial Ratio Calculator example. It calculates key ratios such as ROE, P/E and Current Ratio, interprets them with industry context, generates formatted reports, and works with CSV, JSON and text data.

The tutorial uploads it with the Python SDK as "Financial Ratio Analyzer" from `custom_skills/analyzing-financial-statements`, then tests it on `claude-sonnet-5-5` through `client.beta.messages.create`.